An online book club's web app shows a roster of who is in the video room, but the list goes stale as readers come and go. Kenji, the volunteer who maintains it, wants it to stay current and to show when the connection state shifts.

Four session events in the Zoom Video SDK for Web handle this, as listed in the API reference of the partner-built Zoom plugin in anthropics/knowledge-work-plugins. `connection-change` fires when the connection state changes and carries a `ConnectionChangePayload`. `user-added` means a participant joined, `user-removed` means one left, and `user-updated` means one was updated.

The detail Kenji has to respect is the payload shape. All three user events deliver an array, `ParticipantPropertiesPayload[]`, so his handler loops over it:

```typescript
const client = ZoomVideo.createClient();
client.on('user-added', (participants) => {
  participants.forEach((p) => console.log(p));
});
```